The range 8-12 appears twice in the layout checks for an earnings update: once as the page count and once as the number of embedded charts. The remaining layout items call for a first page with a summary box and key bullets, source lines under all tables, numbers and captions on every figure, and an estimates table comparing old and new numbers. Together they form the Formatting checks of the earnings-analysis skill, published by Anthropic in anthropics/financial-services.